**The `anthropic_beta_claude_tag_` prefix**

`anthropic_beta_claude_tag_` is the prefix on the resource names that Anthropic's Terraform provider uses for Claude Tag, which covers Claude's settings in Slack. Adding `slack_channel` gives `anthropic_beta_claude_tag_slack_channel`, the resource for one channel. Adding `slack_workspace` gives `anthropic_beta_claude_tag_slack_workspace`, the resource for one workspace. These resources call the Claude Tag API for you. That API is in beta, under the header `experimental-claude-tag-2026-10-21`, and is open only to Claude Enterprise organizations.